The Claude Code Migration Kit, Anthropic's starter kit for large-scale language migrations with Claude Code, fixes both the timing and the author of git commits. Commits happen at batch boundaries. They are made by the orchestrating session, the session that coordinates the work, and not by the loop agents. For those agents, the kit's `settings.json` denies mutating git commands.